The `stream` parameter of the Claude Messages API controls how a response is delivered. Setting `"stream": true` when creating a Message makes the API send the response incrementally as server-sent events (SSE). The streamed content includes deltas, which are partial updates to the response, for text, tool use, and thinking. A client reading the connection therefore receives pieces of the Message while it is being produced.

```json
"stream": true
```